**Q: When I list my memory stores in Claude Managed Agents on Amazon Bedrock, I don't see the description or metadata. Did they get lost?**

Those fields are simply not part of the list response. In the beta Amazon Bedrock Memory Stores API, each `memory_store` in the list comes back as a `BetaManagedAgentsBedrockMemoryStoreListItem`, an object that holds only a limited set of fields. Fields such as `description`, `metadata` and `backend` are absent from it. To read them, retrieve the store by its `id`:

```
GET /anthropic/v1/memory_stores/{memory_store_id}
```

So `GET /anthropic/v1/memory_stores` tells you which stores exist, and the retrieve call on an individual store is where you read the other fields.